A startup's first in-house lawyer needs to send a formal letter to a vendor, but the company has never sent one and has no earlier example to copy.

Anthropic's claude-for-legal repository covers this case in the `/demand-draft` skill of its litigation-legal plugin. The skill looks first for a seed doc, an example letter listed for the demand type in the plugin's `CLAUDE.md`. When none has been provided, and only then, it falls back on a built-in soft template.

There are five soft templates: payment demand, breach/cure notice, cease and desist, employment separation demand, and preservation demand. Each is a skeleton of headings and expected content, and Claude uses the one that fits the demand type recorded in the lawyer's intake. The outlines are not fixed forms, since the skill says to "Deviate when the facts require." The result is a draft for attorney review.